**What do the usage numbers look like on a cache hit?**

*System prompt has `cache_control` on its final block. Sent it once already. How do I tell that request two reused it?*

Inspect `usage` in the Claude Messages API response. When a later request reuses the cached system message within the cache lifetime (5 minutes by default), the system tokens move from the write counter to the read counter. `cache_read_input_tokens` equals the token count of the full cached system message. `cache_creation_input_tokens` drops to 0, because nothing new is written to the prompt cache. `input_tokens` covers only the user message, as it did on the first call, so `input_tokens` alone won't reveal a hit. The read field is the one to check.